The platform engineer for a podcast transcription service wants to reject long-lived keys for Claude on Amazon Bedrock, while his batch jobs keep using keys that expire within 12 hours. He knows which actions to deny but not how to single out one kind of key.

Amazon Bedrock bearer tokens (AWS calls them Amazon Bedrock API keys) are either short-term or long-term, and an IAM condition key identifies the type. The policy has one Deny statement per endpoint. In both, `Resource` is `*`, and the `StringEquals` operator requires the endpoint's condition key to equal `LONG_TERM`.

* For `bedrock-mantle`, he denies `bedrock-mantle:CallWithBearerToken` when `bedrock-mantle:bearerTokenType` equals `LONG_TERM`.
* For `bedrock-runtime`, he denies `bedrock:CallWithBearerToken` when `bedrock:bearerTokenType` equals `LONG_TERM`.

That condition limits each Deny statement to long-term tokens, which is the distinction he needed.